**Reading a Zoom scope string part by part**

To work out what a scope such as `contact_center:write:address_book:admin` refers to, split it at the colons. The pieces give the product (`contact_center`), the action (`write`), the resource (`address_book`) and the level (`admin`). The same split works for `crc:read:room:admin`. This four-part layout holds for every scope in the Conference Room Connector tables and the Contact Center address book table of `granular-scopes.md`, the granular OAuth scopes reference in the partner-built Zoom plugin for Claude.